After starting Claude Code in `packages/api/`, you may want proof that `packages/api/CLAUDE.md` and the root `CLAUDE.md` both loaded. The answer is in the **Memory files** list, which appears when you run `/context all`. A different need is shortening a CLAUDE.md that has already been checked in to the repository. For that job, run the `/doctor` checkup.